**Before adopting `ant apply` for our Claude Platform config, I'd like the moving parts. What do I have to learn?**

There are five pieces to `ant apply`, the command in Anthropic's `ant` CLI that keeps agents, environments, skills, memory stores, vaults and deployments as version-controlled files:

1. **File layout.** Each resource kind has its own defined layout.
2. **Kind inference.** The command infers what kind of resource a file is.
3. **Path references.** One file can reference another by its path.
4. **`claude-lock.json`.** The command uses a file with this name, and `--lock-file` is among its flags.
5. **CI.** A setup for running it in continuous integration is documented.

The `ant apply` page in the CLI docs on platform.claude.com gives the layouts, the inference rules and the CI steps.